**A new task comes up in the thread after the call**

Discussion under a set of call notes sometimes surfaces another task, along with the person who will own it. That task can reach the tracker from the thread itself: ask Claude to file it, and a link to the new ticket appears as a reply there. This is a Claude Tag follow-up, and it requires a tracker connection in the channel that is able to create tickets.